Lucía, a corporate treasurer, opens a forecast in which year-three cash shows one figure on the cash flow statement and a different one on the balance sheet. She needs to find where the statements stopped agreeing.

At model scope, its whole-workbook audit, the audit-xls skill runs five cash flow statement tests. The skill is in the earnings-reviewer plugin of Anthropic's anthropics/financial-services repository.

Lucía's problem fails the cash tie-out, which requires cash-flow ending cash to equal balance sheet cash in every period. The second test is CFO + CFI + CFF = Δ Cash, meaning operating, investing and financing cash flows sum to the change in cash. D&A (depreciation and amortization) on the cash flow statement must equal D&A on the income statement. CapEx (capital expenditure) must match the PP&E (property, plant and equipment) rollforward on the balance sheet. Working capital change signs must match balance sheet movements in accounts receivable, accounts payable and inventory.